**Q: I heard Claude's old "Explanatory" output style was deprecated. Is there any way to get that behavior back?**

Yes. The Claude marketplace lists a plugin called Explanatory Output Style, which recreates the functionality of the deprecated "Explanatory" output style. With the plugin enabled, Claude's responses include educational insights about implementation choices and codebase patterns alongside the coding work itself. The marketplace listing describes the plugin as mimicking the old style, and it delivers the behavior through a hook that activates when a new session starts. Expect higher token usage while it is on, because the explanations are additional output.